**We're adding a second EFS bucket. The new file makes seven IAM roles, while our first setup has `anthropic-efs-ingest` and similar. Which version goes where?**

Use the new file for the new bucket only. In Enterprise Frontier Safeguards (EFS, in beta) customer-owned storage on Amazon S3, the file from the Claude Console's **Connect storage** dialog creates seven roles, and it's the only file to run for a new bucket. Fixed names such as `anthropic-efs-ingest` come from an earlier file.

If your first setup passed **Test setup**, change neither it nor its storage destination. Above all, keep the seven-role file out of that setup's Terraform folder: applying it there deletes the fixed-name roles, and Anthropic loses access. With Terraform, each bucket needs its own folder.